The Anthropic SDK is the client library for calling the Claude API, and five of its language versions install with a single package-manager command each. Python uses pip, TypeScript uses npm, Go uses `go get`, C# uses the `dotnet` CLI, and Ruby uses Bundler:

```bash
pip install anthropic                                  # Python
npm install @anthropic-ai/sdk                          # TypeScript
go get github.com/anthropics/anthropic-sdk-go/v2       # Go
dotnet add package Anthropic                           # C#
bundle add anthropic                                   # Ruby
```

Installing one of these is a setup step for building with Claude Managed Agents, which is in beta.